DV01-neutral trade recommendations, in which the legs offset in their sensitivity to a one basis point change in rates, are one output available in the LSEG plugin for Claude. They come alongside a full swap curve carrying government and inflation overlays, and alongside curve metrics like butterflies and 2s10s slope (ten-year against two-year rates). The workflow that produces all of this is named Swap Curve Strategy.